A website testing agent connects Claude to an MCP tool that returns screenshots of pages. Running on Azure, the agent never comments on visual layout, yet the logs show only successful responses, so the developer suspects a bug in the tool.

The hosting option is the thing to check. Claude in Microsoft Foundry offers deployments hosted on Azure and deployments hosted on Anthropic, and the Azure-hosted kind substitutes text for images that come from MCP tools. No error is returned when this happens. That sets it apart from features such as code execution or the Files API, which produce `400 Bad Request` on Azure-hosted deployments.

Because the swap is silent, watching for failed requests will not reveal it. The developer should confirm whether the deployment is hosted on Azure before spending time debugging the screenshot tool.